**Q: Income statement formatting rules in datapack-builder?**

For the Historical Financials tab, which holds the income statement, the datapack-builder skill in Anthropic's Investment Banking plugin gives Claude these rules:

- Years run across as columns in text format, such as 2020, 2021, 2022. Text format keeps Excel from inserting a comma and showing 2,024.
- The units, either $ millions or $ thousands, are specified clearly at the top.
- All financial data uses accounting format.
- Every number is right-aligned.
- A single underline sits above subtotals, and a double underline sits below net income.

These rules cover Tab 2 of the skill's standard 8-tab Excel data pack.